**How the MCP tunnel Helm chart installs and authenticates**

MCP tunnels on Claude Platform let Claude reach MCP servers through a tunnel. The feature is in research preview, and you must request access before trying it.

On Kubernetes, the Anthropic Helm chart installs the tunnel stack as a single Deployment and connects it to a tunnel. That tunnel has two possible origins: the chart's setup hook can create it during installation, or you can create it beforehand in the Claude Console.

The chart also needs a way to authenticate to the Tunnels API. The recommended path is programmatic access, in which a setup component works through Workload Identity Federation (WIF). It takes the cluster's projected ServiceAccount token and exchanges it through a federation rule that you define. It then fetches the tunnel token, generates a certificate authority (CA) and a server certificate, registers the CA with Anthropic, and writes the results to a Kubernetes Secret. An operator never has to handle those secrets by hand.

Certificate upkeep is automated on this path too. A CronJob runs daily and renews the server certificate when needed. It has its own ServiceAccount, distinct from the one the setup component uses, and that name also derives from Helm's `fullname` convention. Because renewal happens locally, the CronJob makes no calls to the Tunnels API. Kubernetes RBAC, which the chart grants, is the only permission it requires, so the federation rule can leave it out.